**Q: I wrote a loop that resumes Claude whenever the turn pauses. How do I keep one runaway turn from eating my budget?**

Track the total yourself. With Resumable Messages (beta), when your code resumes every pause, add up `usage` over the turn's requests and stop at your own limit for that turn. In practice:

1. Pick a limit for the turn.
2. After each request, add its `usage` to a running total.
3. Before resuming, compare the total with the limit, and stop once it is reached.

The Claude API bills every request it serves, retries included, so count those too. `max_tokens`, `server_timeout_minutes` and a server tool's `max_uses` can't replace this check, because each limits a single request.